`data/ca.crt` and `data/tls.crt` are the stored certificate authority (CA) and the proxy's server certificate on a Docker Compose install of a Claude Enterprise MCP tunnel. In the procedure for replacing a CA that the setup component created, you check one against the other after setup reruns, from the deployment directory:

```bash
sudo openssl verify -no-CApath -no-CAstore -CAfile data/ca.crt data/tls.crt
```

`OK` means that the stored CA signed the stored certificate, and you can go on. If anything else appears, don't continue and revoke nothing.